**Settings > Desktop app** in Claude Desktop on Mac is where quick entry shortcuts are managed, including switching them off. Quick entry is the feature that opens Claude from any app through keyboard shortcuts, and enabling it is reversible: its shortcuts can be disabled at any time. In the older Settings layout, the same controls are found in **Settings > System**, under **This computer**.